**Q: How do I check that a finished GIF will meet Slack's requirements? I'm using slack-gif-creator.**

Use the `core.validators` module. Anthropic's slack-gif-creator skill, in the anthropics/skills repository, includes it for checking whether a GIF meets Slack requirements, and it offers two functions. For detailed validation, call `validate_gif`, which returns two values that the skill's example names `passes` and `info`; that example also passes `is_emoji=True` and `verbose=True`. For a quick check, call `is_slack_ready` with the file path, which the skill uses directly as an `if` condition.

```python
from core.validators import validate_gif, is_slack_ready

# Detailed validation
passes, info = validate_gif('my.gif', is_emoji=True, verbose=True)

# Quick check
if is_slack_ready('my.gif'):
    print("Ready!")
```